**Sourcing events that end without a winner**

A buyer may review the bids and award none, or ask for another round. The quote then has no awarded price to draw on, so the `quote-build` skill does not create a sourced line. It leaves the outside-processing line in the state it would have had if the event had not happened, adding that the event remains open. Anthropic's claude-for-manufacturing supplier-bid contract applies this when the selection record's `decision` is `no_award` or `rebid`.